A retailer's HR sync tool matches Claude Enterprise roles to job titles by comparing name strings that someone copied from the claude.ai screen. One role, supplied by Anthropic, never matches.

In the Admin API, a custom role's name is in its `display_name` field. When Anthropic provisioned the role, that value can differ from the label claude.ai shows, and Anthropic might change the name later. Text matching is therefore fragile. The lasting reference is the role's `id`, such as `rbac_role_01CdEfGhIjKlMnOpQrStUv`.

The fix is to store the `id` in the mapping table and fetch the name only for display, as in this Python SDK call, which needs the `read:members` scope:

```python
client = anthropic.Anthropic()

role = client.beta.organization.rbac_roles.retrieve("rbac_role_01CdEfGhIjKlMnOpQrStUv")

print(role.display_name)
```